Seeing exactly what a memory said at an earlier point, for example before a bad edit, means reading a single memory version. In Claude Managed Agents memory stores (public beta), these versions are immutable records of each change to a stored text file. With the ID of the one you want in `version_id`, the Python SDK call is `client.beta.memory_stores.memory_versions.retrieve`, and the old text is in the returned object's `content` field:

```python
version = client.beta.memory_stores.memory_versions.retrieve(
    version_id, memory_store_id=store.id
)
old_text = version.content
```